An interrupt that draws no error yet changes nothing is expected behavior in one Claude Managed Agents (beta) state. A client sends `user.interrupt` to stop a rubric-graded outcome, the platform accepts the event, and no `result: "interrupted"` follows for it. The outcome is still the session's active one. This happens when the session has hit its session budget and paused there, the state reported as `budget_reached`. Outside that pause, the same event would have marked the outcome interrupted.